Prompts and tool calls that your AI security server denies will go through during a file-rule trial if you run that trial without blocking at the **Mode** level. In Inference hooks for Claude Enterprise, the option that collects verdicts without acting on a deny is **Shadow mode**, and it can't be narrowed to the beta file checks. Note the **Mode** you're leaving, for example **Block the request**, so that you can return to it when the server's records look correct.